A volunteer contributor audits a local checkout of a community chat server and would like to speak to the maintainers herself, on her own schedule. She wonders whether the tool will contact them or post patches first.

The instructions in the Claude Security plugin for Claude Code rule that out. Stage 1 (Default Attack Surface Reduction) of its attack-surface-analysis skill tells Claude to stop before publishing or reporting anything. Upstream contact, vulnerability reports and public patches are sent by the user, not by Claude. What Claude leaves behind are the gate patches, which put default-reachable but unused code out of an attacker's reach, stored under the stage's `gates/` directory for the user. Claude's report serves as the writeup. Any message or patch that reaches the chat server's maintainers is one the contributor sends herself.